**Q: I cloned the Chat SDK × Managed Agents quickstart and it all works, but replies land in one piece instead of streaming word by word. No errors anywhere. I must have broken something in the bridge code, yes?**

Those symptoms match an organization-level gate, not a code fault. The quickstart's `skill.md` says token-preview streaming for Claude Managed Agents is still enabled per organization while the 2026-07-01 update rolls out. Without that gate, everything works and nothing streams: the `event_deltas` query parameter, which requests text previews, is silently ignored, no `event_start` event ever arrives, and every reply posts whole. In the file's words, "That is the org, not your code." An `@anthropic-ai/sdk` version without `event_deltas` produces the same whole-message behavior; the quickstart uses 1.0 or later.